**Q: We're rolling out Claude Tag carefully. What can we lock down? Also, a colleague on a Team plan says she only has one toggle.**

Workspace pairing and restrictions, in the admin settings at `claude.ai/admin-settings/claude-tag`, cover which Slack workspaces are paired, whether DMs are allowed, guest-channel behavior, which channels Claude can search, and who can invoke Claude. They also cover whether Claude is on in each scope and each scope's Claude Tag version. A scope is a channel, a workspace, or the whole organization.

Your colleague's view is expected: some Team plan organizations have a single on-or-off switch in place of the per-scope settings. Most controls need the Owner role or, on the Enterprise plan, the Claude Tag Admin permission.